An agent, an environment and any optional files, GitHub repositories, memory stores or vaults describe what a Claude Managed Agents (beta) session runs with. Those settings do not say when a recurring run should begin or what should get it going. A scheduled deployment bundles the same session settings and answers those two questions with two additional fields. The cron timing goes in `schedule`, while the events that start each run go in `initial_events`.